A headless integration with its own UI may want to gather answers to Claude Code's questions itself. Version 2.1.85, dated March 26, 2026, opened a route for this through hooks. The integration collects the answers, and its hook returns two things together: `updatedInput` and `permissionDecision: "allow"`. The hook event that does this is `PreToolUse`, and the call it satisfies is `AskUserQuestion`.